Under the cash-flow-snapshot skill in Anthropic's Small Business plugin, a tool connected through `build-connector` gets no special status. `build-connector` is the option Claude offers for a tool that isn't connected or listed. Once the connection exists, the tool joins the cash forecasting skill like any other optional connector, and the same approval gates apply to it.